**`ANTHROPIC_BASE_URL` and `ANTHROPIC_API_KEY` with the hosted guides' examples**

`ANTHROPIC_BASE_URL` and `ANTHROPIC_API_KEY` direct the official SDK and the `ant` CLI to a self-hosted Claude Managed Agents server. The first holds the server's address and the second holds the server API key. In a terminal where both are set, the SDK and CLI examples from Anthropic's hosted Managed Agents guides call your server. The cURL examples need an edit first: they name `https://api.anthropic.com`, so replace that address with `$ANTHROPIC_BASE_URL`. For the quickstart stack, run this from the directory that holds `.env`:

```bash
export ANTHROPIC_BASE_URL=http://127.0.0.1:8400
export ANTHROPIC_API_KEY=$(grep '^CMA_SERVER__API_KEY=' .env | cut -d= -f2)
```